map-instances is the Timebase Atlas plugin component that populates a Timebase Atlas domain with instances. It works by authoring instance maps, which are `.map.json` definitions. The Claude marketplace listing for the plugin gives equipment, sites, tags and the relationships between them as the things that map-instances adds to a domain in this way.